**How to get ready for a first digest in the regulatory-legal plugin**

These steps follow the closing guidance of `/regulatory-legal:cold-start-interview`, the setup skill of the regulatory-legal plugin in Anthropic's claude-for-legal repository.

**Connect a research tool.** The skill has Claude advise doing this before the first digest or gap check. A connected tool lets citations be verified against a current database, and in its absence every citation is flagged as unverified. In Cowork the path is Settings → Connectors. In Claude Code the user authorizes the tool when a skill prompts for it.

**Read the config.** It is a plain-text file, open to direct editing:

```
~/.claude/plugins/config/claude-for-legal/regulatory-legal/CLAUDE.md
```

Its feed configuration block holds two tables worth checking. The free feeds table, marked "always active", lists each regulator with Federal Register API, RSS or manual as its Source, plus an endpoint or "manual entry". The paid feeds table applies only if paid feeds are configured. Its columns are Service, Subscription and Alerts, and it has a row for a paid feed provider with alert names and a row for CourtListener with tracker names.

**Correct or confirm as needed.** Three commands cover changes beyond a hand edit:

```
/regulatory-legal:cold-start-interview --check-integrations
/regulatory-legal:cold-start-interview --redo <section>
/regulatory-legal:cold-start-interview --redo
```

The first re-checks what is connected, the second re-interviews a single part, and the third repeats the full interview.

**Respond to the two closing offers.** The skill instructs Claude to offer to index the policy library, the user's set of internal policies, right away at the end of setup. It also calls for an offer of a first feed check that looks back over the last 30 days as a test.